An HR onboarding agent fails on its third turn with a 400 `thread_unsupported_request`, just after the code marks a long handbook excerpt for caching. The agent runs on a message thread, the beta Messages API feature that stores a conversation server-side (header `message-threads-2026-08-12`).

A request with `thread` may carry at most 4 `cache_control` breakpoints, and some are easy to overlook. The top-level `cache_control` counts as one. Breakpoints that the create request placed on `system` and `tools` count again on every continue request, even though a continue request leaves those fields out. Here the create request had two on `system` and one on `tools`; with the top-level one, the budget was already spent, and the handbook marker was the fifth.

A breakpoint can't be moved or removed once sent on a thread. Either drop the handbook marker, or start a new thread with fewer breakpoints on `system` and `tools`.